Rules about what trial participants may eat or drink, when they take meals relative to dosing, their caffeine, alcohol or tobacco intake, and how active they may be all need a place in a protocol, along with considerations for household contacts. A trial without such restrictions marks that place as not applicable. In the NIH-FDA clinical trial protocol template for Phase 2 and 3 trials, included in Anthropic's clinical-trial-protocol skill (anthropics/healthcare on GitHub), the place is Section 5.3 Lifestyle Considerations.